Your own back end is where a web app's Claude API credential belongs. In the typical design, the web front end calls the back end, which holds the credential and makes the call to the Claude API. Code running in users' browsers shouldn't call the API itself, since anyone using a webpage can read a credential placed in that page's code.